**Making scheduled posts from Claude readable at a glance**

A Slack channel that receives a digest or monitor on a schedule sees it again and again, so each post should be quick to scan. Consider this request:

```text
@Claude every 6 hours, check #alerts and post one line per item: 🔴 needs a person, 🟡 watch, 🟢 fine. Skip 🟢 unless something changed.
```

"One line per item" fixes the length, the three colored markers form the status legend, and the last sentence names what to omit. Together they specify the output format, which any recurring Claude Tag task should include.